Two parts of a game studio's pipeline use Claude. A script names item drops through plain API calls, and an agent built on Managed Agents tidies localization files. The lead wants both to stop reasoning before acting, and can't find the switch for the agent.

No such switch exists there. In Managed Agents, thinking is always on, and the control for faster or cheaper work is effort, lowered on the agent's model.

Turning off thinking belongs to the Messages API alone (`/v1/messages` with `thinking`), on select models. The script sets `thinking.type` to the value its model accepts, as in this Python call to Claude Haiku 5.5, valid at `high` effort or lower:

```python
response = client.messages.create(
    model="claude-haiku-5-5",
    max_tokens=1024,
    thinking={"type": "disabled"},
    messages=[{"role": "user", "content": "Name a rusty sword. Name only."}],
)
```